Enabling two or more Claude beta features on the same request comes down to how their names are packed. On platforms that receive betas by header, join the names with commas and send a single line. Splitting them over several lines fails on Google Cloud, where only one is read and the rest are ignored. The line in question is the `anthropic-beta` header.

```http
anthropic-beta: mid-conversation-tool-changes-2026-07-01,thinking-binding-controls-2026-08-01
```